A game developer agrees with an upload that Claude Code was stopped from making, but she wants a few minutes to finish editing an asset before it runs. She has been leaving the dialog open as a makeshift pause button.

Claude Code can approve a blocked action for later. In the terminal, the **Recently blocked** tab of `/permissions` lists actions stopped by auto mode, where a classifier checks tool calls in place of routine permission prompts. Pressing `r` approves an action and lets Claude retry it. To avoid an immediate retry, she presses `Enter` on the row instead, then `Esc`. The row leaves the tab, and Claude may retry the action after her next message, once Claude finishes.

One exception applies: if she also pressed `r` on another row, the `Enter` row stays on the tab and Claude isn't told about it.